System prompt instructions are the first tool for getting more progress updates, the notes between tool calls that a Messages API beta makes visible. State the moments when you want one, such as before the first tool call and at the end. In the Python SDK, that goes in the `system` argument:

```python
system="Send a progress update before the first tool call and at the end.",
```

The request is worth making because supported models, Claude Opus 5.6 among them, write fewer updates at higher effort and during long chains of tool calls.